**I just added Windsor.ai for YouTube & Video to Claude and I'm new to all this. Is there something that walks me through setup?**

There is. The Windsor.ai for YouTube & Video plugin includes a component called `video-get-started`, whose job is to set up the plugin and get you to a first answer. Its steps include signing in to the Windsor.ai video MCP server and then either connecting a YouTube channel or following public YouTube channels. Following public channels is also what the plugin's competitor comparison relies on, since `/competitor-channels` compares the public channels you follow in Windsor.ai.